**Q: So if I plan carefully enough with the scientific-problem-selection skill, I shouldn't hit any crises in my research, right?**

A: That isn't the skill's position. Its "Adversity Principle" says crises are inevitable, so you shouldn't be surprised by them. The same principle says crises are opportune, so you shouldn't waste them either. The strategy it recommends has two parts carried out simultaneously: fix the problem and upgrade the project. This skill in Anthropic's Bio-Research plugin includes a component for the purpose, Skill 6, Adversity Response, which prepares researchers to treat crises as opportunities.